**Hand-written URL with a plus sign and spaces in the tag**

*I'm typing a cURL request to the Usage and Cost Analytics API, and the project tag value is `Sales + Ops`. What do I have to escape?*

In a URL that you write yourself, URL-encode any value that has spaces or other special characters, such as `+` or `&`:

```
tags[claude_project][team][]=Sales%20%2B%20Ops
```

For keys, encode a `+` or `=`. Pass cURL the `-g` option too, so that it sends the square brackets as written.

If you later move the request to the SDK or the `ant` CLI, pass `Sales + Ops` unencoded, because those tools encode keys and values for you. Either way the filter ends up in the URL and can appear in request logs. Project tag reports are in beta (header `analytics-usage-cost-2026-08-24`).